**Default privacy of Claude artifacts**

A Claude artifact starts private to you, the person who made it. Artifacts are the designs, decks, documents, dashboards, and small interactive tools that Claude produces beside a conversation, and you can edit them and come back to them later. Sharing one with other people is possible, but private is the state each artifact begins in.